**Q: A connector we added in the Enterprise Admin Console gives a 401 in the Claude Office add-in. I read that `"discover": true` fixes that, but I can't find where to put it.**

That setting belongs to entries in `mcp_servers`, so it isn't the fix here. For an MCP server from the Enterprise Admin Console, in a Claude for M365 deployment through a third-party platform such as Microsoft Foundry or an LLM gateway, use the console's fields.

Start by checking that the entries under "Headers" are still valid on the server. If the server needs a credential, set "OAuth" to "Auto-register (dynamic client registration)" so that members sign in. With that option selected, the server must meet the add-in's OAuth sign-in requirements, so compare it against them.